So that any reachability claim can be checked against a trace, Claude stores one record per candidate in `findings/`, using the candidate's id as its name. Someone opening such a record sees where an attacker enters, what authentication is required, what interaction is required, which code path is followed, and the lines of code that become reachable. A candidate here is default-reachable code that no default functionality uses. This five-item record belongs to Stage 1, Default Attack Surface Reduction, of the attack-surface-analysis skill in the Claude Security plugin.